No trace of the request at all: you read the last 15 minutes of a Claude Enterprise MCP tunnel's client and proxy logs, and the failed call left nothing in either. With no log line to interpret, verify three things instead, namely the organization, the certificate, and the route. Those checks are grouped under the troubleshooting case named "Adding the connector fails, or no tools appear". A research preview tunnel must run release 3.0.0 or newer before these instructions apply to it.